Neither Fable nor Mythos appears among the models that reason between tool calls on Microsoft Foundry (hosted on Azure). A developer who wants that behavior, called interleaved thinking, from those families can find it in the Messages API on Microsoft Foundry (hosted on Anthropic) or Claude Models on Google Cloud (Google managed). Each of those two platforms lists versions 5, 5.1 and 5.2 of both Claude Mythos and Claude Fable as Available.